Thread-level `usage` and session-level `usage` are two scopes of cost reporting in Claude Managed Agents. On a thread, `usage` gives the `list_cost` and `active_seconds` of that one thread. On the session object, `usage` gives totals for the whole session, and the `session.usage` event carries those same totals. The two scopes do not reconcile by addition: the costs of the individual threads do not sum to the session total. Whenever one cost figure has to stand for the session, the session-level one is authoritative.